**Knowing when to stop submitting follow-up batches**

The stopping point is the end of Claude's turn, which may take more than one extra batch. A resumed request can pause again, so each round of Message Batch results gets the same inspection once the batch is over. Any `succeeded` message that still offers a token needs another round, with that `token` submitted in a fresh batch. The signal to read is `stop_details.resumption` with a `type` of `available`, part of the Resumable Messages beta on the Claude API.